The recommended Claude Design rollout for Team and Enterprise organizations has four phases:

1. **Design system setup:** 2–4 trusted designers and design leads create and validate the design system, including product templates, and review generated output for brand consistency before proceeding.
2. **Design team onboarding:** the full design team stress-tests the design system across real projects.
3. **Product and UX onboarding:** product managers, UX researchers, and adjacent functions join.
4. **Broader organization:** access opens to the entire organization or to specific departments.